**A server started by a call stops after a quiet spell**

Say that a `bash` call launches a development server and returns. The server may keep going past the call's timeout or after you interrupt the agent, and it doesn't hold the thread in `running`. If a few minutes then pass without any call to the sandbox, it may stop, and an open script offers no protection. That describes a background process in a cloud environment under async tools (beta) in Claude Managed Agents.